A clinic operations manager is tracking appointments for a branch that opened this month. Last month's count is zero, and he wonders what the growth figure on his dashboard tile will say. In the `/build-dashboard` skill from the data plugin of Anthropic's knowledge-work-plugins repository, the JavaScript function `renderKPI(elementId, value, previousValue, format = 'number')` fills in such a tile. It always writes the headline value, then guards the comparison:

```javascript
el.textContent = formatValue(value, format);

if (previousValue && previousValue !== 0) {
    const pctChange = ((value - previousValue) / previousValue) * 100;
```

`formatValue` is the skill's number-formatting helper, and `format` defaults to `'number'`. Because the change divides by `previousValue`, it is computed and displayed only when a prior value exists and is not zero. For his new branch, the appointment count appears and the function leaves the change text untouched.